**Trying Managed Agents 0.20.0 before you commit to it**

Teams that want a trial period on self-hosted Claude Managed Agents 0.20.0 have one default to change first. Dynamic workflows became active by default in that release, and the first workflow run narrows your way back: from then on, a rollback means restoring a backup and giving up everything written after it. To avoid that during the trial, turn workflows off in the new release's server settings before the maintenance window by giving `workflows.enabled` the value `false`.